**Which currency and time window do spend summary numbers use?**

*"I've been hardcoding dollars when displaying spend summaries. Safe? And how do I know what time span a row covers?"*

Read the unit from the response. In a `BetaSpendSummary`, which appears as `spend_summary` on spend limit increase requests in the Claude API's beta organization API, `currency` is the ISO 4217 code of your organization's billing currency, such as `"USD"`. It sets the unit for two fields, `amount` and `period_to_date_spend`, and both are expressed in that currency's minor unit (cents when it is USD).

The time span comes from the row's `period` field, which tells you the period that the effective limit and the spend figure are reported for: daily, weekly or monthly.